**The `<host> doesn’t have this conversation` card in Claude Desktop**

`<host> doesn’t have this conversation` is an error card in a Claude Desktop SSH session, with the remote machine's name in place of `<host>`. It means that Claude Code didn't find the conversation's saved history, which by default is under `~/.claude/projects/` on the remote machine. If that folder is missing for your SSH user, restore it, for example by mounting the home directory, and then select **Try again**. Be careful with **Start fresh**: once you select it, the session can't return to the earlier conversation.